A business school instructor prints several long model-written reports in class, and the students cannot tell where one report stops and the next begins.

The Claude Cookbook notebook "Basic workflows" (December 19, 2024) handles this in its parallelization example, where one prompt is run concurrently over several inputs. The Python pattern calls the notebook's helper `parallel(prompt, inputs)`, saves the list of analyses, and loops over it. Below, `stakeholders` is a list of four strings describing Customers, Employees, Investors and Suppliers.

```python
impact_results = parallel(
    """Analyze how market changes will impact this stakeholder group.
    Provide specific impacts and recommended actions.
    Format with clear sections and priorities.""",
    stakeholders,
)

for result in impact_results:
    print(result)
    print("+" * 80)
```

Each analysis is followed by a line of 80 plus signs, which marks the boundary between reports. The notebook describes its implementations as samples that demonstrate core concepts, not production code, which matches the instructor's teaching purpose.